Stopping the Claude Office add-in from running at all, or stopping users from attaching files to a conversation, each has its own feature slug in `disabled_features`. The first is the kill switch `addin.access`, and the second is `file.upload`. The claude-for-msft-365-install plugin's guidance is that the kill switch almost always calls for a document `resource`, which access policies provide by scoping a rule to matching documents. File upload restrictions are usually given a `resource` scope too.